**My webhook endpoint never hears about workflow phases or run endings. Did I misconfigure something?**

Your configuration isn't the cause. In Claude Managed Agents (beta), the `workflow_run.*` events that report a workflow run's start, phases and end don't trigger webhooks. You have two ways to follow a run. One is to read the session's event stream, which is the stream of the primary thread. The other is to list the session's events, which returns the run events too.

The run's agents each work in their own session thread, and status events from those threads arrive on that same session stream. One subscription therefore gives you both the run's lifecycle and its threads' status changes.